A backend developer at a fitness startup has a path, `/videosdk/sessions`, copied from a colleague's message, but no idea which host it belongs to or whether a version prefix is needed.

The Zoom plugin's Video SDK API reference (`video-sdk-api.md` in the plugin's `rest-api` skill, part of anthropics/knowledge-work-plugins) gives the base URL of the Zoom Video SDK REST API as `https://api.zoom.us/v2`. The version, `v2`, is already part of that base. Each endpoint path in the inventory begins with `/videosdk/`, so a full address is the base URL followed by the listed path.

For listing sessions, the developer combines the two like this:

```
GET https://api.zoom.us/v2/videosdk/sessions
```

The same pattern gives `https://api.zoom.us/v2/videosdk/recordings` for an account's recordings. For authentication details, the reference points to a separate file, `authentication.md`.